**The `anthropic` crate (Rust SDK, beta)**

The `anthropic` crate is Anthropic's Rust SDK for the Claude API. It is in beta and is distributed through crates.io. A project adds it with two Cargo commands: one for the SDK itself and one for `tokio`, with the `macros` and `rt-multi-thread` features turned on.

```bash
cargo add anthropic
cargo add tokio --features macros,rt-multi-thread
```